# Forum thread: "Activate keeps failing, but differently each time"

**Question.** We're setting up customer-owned storage for Enterprise Frontier Safeguards (beta) on a Google Cloud Storage bucket. After the Terraform apply, I run this with the Python SDK against our External Storage, Anthropic's record of the bucket:

```python
import anthropic

client = anthropic.Anthropic()

storage = client.beta.organization.external_storage.activate(
    "estrg_01SDCCSbTxrXDpWc1phhtcfK"
)

print(f"status: {storage.status.type}")
```

I got a 400 this morning and a 503 this afternoon. Would the **Test setup** button in the Claude Console be more reliable? Am I missing a request body?

**Accepted answer.** The activate request takes no body, and **Test setup** sends that very request, so the button isn't a different check. When all checks pass, your script prints `status: available`.

Look at `error.details.error_code` in each response.

Your 400 is one of two things. If the code is `storage_verification_failed`, a check failed: read `error.details.failed_checks` and do what every `message` in it asks. If the 400 has no error code, Anthropic refused the bucket's region, project number, or name, and the error's own `message` gives the fix.

Once you've fixed a failed check, send activate again. Allow 10 minutes first if the fix involved another Terraform apply. One exception: a `message` may tell you to create new External Storage, and then the new record is the one to activate, so change the ID in your script.

A 503 without an error code means Anthropic couldn't run its check at all. Retry in a few minutes, and contact your Anthropic account team if it continues. You may see the same 503 later, on the request that attaches the bucket to a workspace.